**Inventory tab and Plugins page: two forms of an item's page**

The **Inventory** tab and the **Plugins** page in Claude's **Organization settings** (Team and Enterprise plans) both open a page for each plugin or skill, and they arrange it differently. Opened from the **Inventory** tab, the item's page is divided into sections such as **Connectors & tools** and **Version history**. Opened from the **Plugins** page, it presents the same information on tabs.